Picture a coordinator limited to `docs.example.com` and a roster agent limited to `arxiv.org` in a multiagent Claude Managed Agents session. Both limits bind the roster agent at once, so no host satisfies them. The web tool is not removed from the agent, and the model learns of the condition from the tool description. The remedy is a roster allow-list that fits within the coordinator's. Until then, every call ends in `url_not_allowed`, the outcome of disjoint `allowed_domains` lists.